**Upgrading a cached conversation to the 1-hour duration**

Raising the prompt cache duration from 5 minutes to 1 hour partway through a conversation triggers one complete rewrite. Anthropic tested this on October 21, 2026, on the Messages API with Claude Fable 5.1, Claude Opus 5.5, Claude Sonnet 5.5 and Claude Haiku 5.5. The first 1-hour request that added a turn read nothing and wrote the whole prompt at the 1-hour price in 55 of 55 trials; the following 1-hour request read everything in 36 of 36. A system prompt cached at 1 hour from the first request remained readable (12 of 12).